# Code review: a non-interactive Claude Code script that uses fast mode

**Submitted change.** The author runs Claude Code against the Anthropic API, outside a cloud session, and their sessions still start on Claude Opus 4.8.

```bash
claude -p "Summarize this project" --settings '{"fastMode": true}'
```

**Comment 1, approve the `--settings` flag.** To use `/fast` in non-interactive mode outside a cloud session, fast mode has to be in the `--settings` value at startup. If it is toggled afterwards, only that session is affected. Launching this way also helps with cost, since enabling fast mode at the beginning of a session is more efficient than switching it on mid-conversation.

**Comment 2, blocking: name the model.** Opus 4.8 lost fast mode: it was deprecated on October 30, 2026, and removed on November 30, 2026. The API rejects Opus 4.8 requests while fast mode is on. Pin Opus 5.5:

```bash
claude -p "Summarize this project" --model claude-opus-5-5 --settings '{"fastMode": true}'
```

Your interactive sessions need the same attention. Run `/model claude-opus-5-5`, which needs Claude Code v2.1.280 or later, to keep fast mode, or run `/fast off` to remain on Opus 4.8 at standard speed.

**Comment 3, question: is anyone waiting for the output?** Fast mode is a high-speed configuration for supported Opus and Fable models. It makes the model up to 2.5x faster and charges more per token. Rapid iteration and live debugging are the kinds of interactive work it suits. If this script runs unattended and cost matters more than latency, leave fast mode off.